Seven Zoom webhook events cover recordings, by the count in the webhooks reference of the partner-built Zoom plugin for Claude (repository anthropics/knowledge-work-plugins). Starting and stopping map to `recording.started` and `recording.stopped`; pausing and resuming map to `recording.paused` and `recording.resumed`. Readiness for download is `recording.completed`, a move to the trash is `recording.trashed`, and permanent deletion is `recording.deleted`.